Lobby screens in an office tower show a two-line notice: a title, then one sentence. Drafts from Claude Sonnet 5.6 (`claude-sonnet-5-6`) are displayed exactly as received, so a lead-in such as "Here is your notice" would waste a line. This model rejects a prefill (a final `assistant` message that Claude continues) with a 400 error.

The system prompt, which is the `system` field of the Messages API request, handles both needs. For an output format other than schema-following JSON, the developer describes the format there: a title line, then a single sentence. To get no preamble, the developer asks in the same place for a direct answer. The `messages` array ends with a `user` message.

A prefill fixes how a response starts, and a system prompt instruction doesn't guarantee that. The signage code therefore checks the response's text before it reaches a screen.